A festival organizer needs more than a single poster. She wants several related images and asks how Claude would handle extra pages and how they would be delivered.

The canvas-design skill in Anthropic's GitHub repository anthropics/skills covers this under "MULTI-PAGE OPTION". Ordinarily the skill has Claude produce one single page as a PDF or PNG, based on a design philosophy, which is the aesthetic manifesto Claude writes first as a .md file. The multi-page option applies only when additional pages are requested, so the organizer has to ask for them.

Once she does, Claude is instructed to create more pages along the same lines as the design philosophy "but distinctly different as well." For delivery, the skill gives two forms: the pages are bundled in the same .pdf, or they are supplied as many .png files.